Replacing the placeholder `0000` in a Model Context Protocol (MCP) SEP draft happens after the pull request exists and has a number. At that point the author amends the commit, renaming the file to `{PR-number}-{slug}.md` and changing two header values, so that they read `SEP-{PR-number}` and `PR: #{PR-number}`. This renaming step belongs to the author workflow for MCP proposals defined by SEP-1850, "PR-Based SEP Workflow", which was accepted on 2025-11-28.